For a laundromat chain's machine-fault reporter, the conditions for trusted GitHub runs are decided. What remains is saying which account those runs become, in which workspace, and how the workflow learns the rule's ID.

The remaining arguments of `anthropic_federation_rule` in the Anthropic Terraform provider carry that information, and an output exposes the ID that the workflow authenticates with:

```hcl
resource "anthropic_federation_rule" "deploy" {
  name      = "faults-deploy"
  issuer_id = anthropic_federation_issuer.github.id
  match = {
    claims = {
      repository_id       = var.github_repository_id
      repository_owner_id = var.github_repository_owner_id
      ref                 = "refs/heads/main"
      event_name          = "push"
    }
  }
  oauth_scope = "workspace:developer"
  target = {
    service_account = { service_account_id = anthropic_service_account.ci.id }
  }
  workspace_id = anthropic_workspace.faults.id
}

output "federation_rule_id" {
  value = anthropic_federation_rule.deploy.id
}
```

When a run matches, it trades its OIDC token for a short-lived Claude API access token, which acts as the targeted service account in that workspace.